`applies_to_all_workspaces` is a boolean on a Claude Platform Workload Identity Federation rule. Setting it to `true` enables the rule in every workspace in the organization instead of a single named one. When creating a rule, supply either this setting or `workspace_id`. The `workspace_id` alternative takes a `wrkspc_...` ID and picks the workspace whose quota, billing and rate limits govern tokens minted under the rule. That workspace has to be in the same organization, with the rule's target service account among its members.